**A plugin asked me for an API key while I was in Code, in Claude Desktop on third-party (3P). It was marked sensitive. Where did my key end up, and is it encrypted?**

A plugin can ask for a value that it marks as sensitive, such as an API key. This is a secret plugin setting, and a value entered in **Code** goes to Claude Code's own credential store.

What that store is depends on your operating system. On Linux, and on Windows by default, it is an unencrypted file, so the "sensitive" marking doesn't mean the value is encrypted there. On macOS the value goes to the login keychain, with the unencrypted file as the fallback if the keychain rejects the write.